The Anthropic Software Directory Terms give Anthropic licenses over descriptions and documentation of submitted Software, such as an MCP server, Skill folder, plugin, or app. The licenses are non-exclusive, royalty-free, and worldwide, and they allow Anthropic to reproduce, display, and distribute any Software descriptions and documentation that the submitter provides or that are made available through the Software. They apply in connection with presenting the Software in Directories, meaning Anthropic's directories, repositories, surfaces, and similar offerings.